A bookkeeping assistant for accounting firms calls the Claude API from two places: a chat window and a background job that categorizes receipts. The developer identifies the firm on chat requests only and leaves the background job unmarked.

Claude Platform's user profiles are meant to cover both paths. A user profile stands for one end customer and has an ID such as `uprof_011CZkZCu8hGbp5mYRQgUmz9`. The platform sends that ID on every request it makes for that customer, so the receipt job needs it as much as the chat does.

The ID is how Anthropic separates one firm's traffic from the bookkeeping company's own traffic and from that of the other firms. With that separation, a restriction or a ban can apply to a single user profile. The fix is to look up the firm's profile ID in the job and include it with each call.